Blockchain accounting workflows, ledger management and transaction analysis inside Claude Code are the stated scope of one plugin in the anthropics/claude-plugins-community repository on GitHub. That plugin sits in the directory `tres-finance-plugin`. According to its own README, it is "the official" plugin from TRES Finance (tres.finance) for Claude Code, and it is known as the TRES Finance plugin.